A `deployment_run` is the record that Claude Managed Agents (beta) writes for each trigger attempt of a deployment, the resource that runs an agent on a cron schedule. Scheduled triggers and manual triggers both produce one. Its ID has the prefix `drun_`. The record carries one of two outcomes: the `session_id` of the session that was created, or an `error.type`.